**`workflow_run_open` on archive and delete**

`"workflow_run_open"` is a value that `error.details.error_code` can carry on a 400 from Claude Managed Agents (beta). It can appear when you archive or delete a session while a dynamic workflow run, a multi-thread job the agent started, is still open. The refusal can come whatever status the session reports. It isn't guaranteed either: the server might accept the request and end the run's work. The safe order is to ask the agent to stop its runs, or wait for each run's `workflow_run.status_ended`, and then send the request when the session is `idle`. A paused run might not end by itself.